The Claude Cookbook notebook "Cost Optimization on the Claude API" needs a `.env` file in its directory containing `ANTHROPIC_API_KEY=your-anthropic-api-key`. After that, install the dependencies, load the key and create a client with Anthropic's Python SDK. A full top-to-bottom run costs about $40 in API credits, so running cells live is recommended only when experimenting with the inputs.

```python
%pip install --upgrade anthropic matplotlib pillow python-dotenv

import anthropic
from dotenv import load_dotenv

load_dotenv()
client = anthropic.Anthropic()
```